**Receiving pushed files without buffering them whole**

A maker's device never has to hold an entire file in a buffer while the Claude desktop app pushes a folder to it over Bluetooth LE. Data arrives in order as base64-encoded chunks, and the desktop holds back each message until the previous one has been acknowledged, so the firmware can simply decode and append. All regular files in the folder are transferred, with dotfiles left out and no recursion. This sequential behavior belongs to folder push in the Hardware Buddy BLE protocol.